**New here. The Claude API service account calls want an `org:admin` token, but where does one come from?**

There are two ways to obtain the OAuth access token with the `org:admin` scope that the Claude API's beta Service Accounts endpoints require. The first is to log in from the command line and request that scope:

```
ant auth login --scope org:admin
```

The second is a workload identity federation (WIF) rule, which can also be the origin of the token. A token from either route works for the endpoints under `/v1/organizations/service_accounts`, provided it has the `org:admin` scope. An Admin API key is not a third option, since these endpoints don't accept one. Anthropic's documentation points to the guide "Manage WIF with the Admin API" for more detail.